**Finding the cause of a failed project tags request**

To learn why the Claude Admin API rejected a project tags (beta) request, read the standard error body. A `404`, like most other errors, carries no `details` object, but many `400` and `403` responses do. This one rejects a tag name that the organization hasn't defined:

```json
{
  "type": "error",
  "error": {
    "type": "invalid_request_error",
    "message": "tags: every key must name a tag key defined in claude.ai's settings",
    "details": { "error_code": "unknown_tag_key" }
  },
  "request_id": "req_018EeWyXxfu5pfWkrYcMdjWG"
}
```

The cause, here `unknown_tag_key`, is found at the path `error.details.error_code`.